**Q: A customer sent us a written description of a part and no drawing at all. What does rfq-to-quote do with that?**

That is Path A of the design step in Claude for Manufacturing's rfq-to-quote skill. It uses the same build as C2, the drawing-based path, with the text in place of the drawing. Every dimension and tolerance is marked `reading_basis: from_text`, and its `source_ref` names the file and the line or paragraph it came from.

Text almost never states datums, so any datum the build needs is marked `inferred` and shown at Gate 3, the estimator's review. The estimate is emitted with:

```
origin: built_from_text
drawing_revision_priced_to: null
```

Such a line is a rough order of magnitude only, never a firm quote.